**Q: I already have a data analysis skill for our warehouse, but it knows nothing about marketing. Once I tell Claude that's the gap, what does data-context-extractor do next?**

It moves to Step 3 of Iteration Mode, called "Targeted Discovery". The data-context-extractor skill belongs to the data plugin in Anthropic's anthropics/knowledge-work-plugins repository, and Iteration Mode is its workflow for improving an existing skill. For the identified domain, the step tells Claude to do three things. First, it uses the `~~data warehouse` schema tools to find tables in that domain. Second, it asks you domain-specific questions. Third, it creates a new reference file at `references/[domain].md`, built from the domain template. For your marketing gap, that file would be `references/marketing.md`.